Token recounting, meaning measuring prompts again with `model` set to `claude-haiku-5-5`, belongs in every migration to Claude Haiku 5.5. Identical text yields approximately 30 percent more tokens than on Claude Haiku 4.5, and the exact increase depends on the content. Large images count as more visual tokens as well, which raises cost. With the new counts in hand, review `max_tokens` limits in Messages API requests and redo cost estimates.